**Q: Honestly, wouldn't it have been simpler to keep one MCP handshake call and bolt on a few extra parameters for stateless mode?**

The authors of SEP-2575, "Make MCP Stateless" (a Model Context Protocol proposal created 2025-06-18, status Final), considered exactly that: keeping a single monolithic handshake RPC and adding parameters and logic to support the stateless-first model. They rejected it for two reasons. A single do-it-all RPC is difficult to implement, test and evolve. It also forces every client, even the simplest, to be aware of the protocol's most complex features. The proposal instead separates the concerns into single-purpose pieces such as `server/discover`, arguing that this makes MCP easier to learn and implement correctly, and more extensible later.